Two backend developers at a retailer share a desk and use the same LLM gateway, and both have telemetry turned off in Claude Code. One upgraded yesterday, and a feature now behaves differently on his machine than on his colleague's. No error appeared.

Feature-flag defaults can explain this. A Claude Code session that doesn't fetch feature flags from Anthropic falls back on the flag defaults built into the version installed on that machine. Sessions with telemetry turned off are one example, and sessions on a cloud provider are another. When a release ships a different default, those developers get the new behavior the moment they upgrade. An administrator who wants such developers to stay consistent pins the version with `requiredMaximumVersion`, or with `DISABLE_UPDATES` when Claude Code is distributed through the organization's own channel.